**Agents overview, Observability, and Sessions on Claude Platform on AWS**

**Agents overview** is the Claude Console page that reports session counts, error rates, and active time for the Claude Managed Agents in a Claude Platform on AWS workspace. Two other views complement it: an agent's **Observability** tab, on the **Agents** page, shows that agent's session analytics, and **Sessions** shows agent sessions and event history. IAM action checks are bypassed by the **Observability** tab and by **Agents overview**, apart from its list of agents, since those parts don't go through the AWS gateway.